A newly hired platform lead at a software firm keeps hearing that certain colleagues "have more access" in Claude, and he wants to see what each role actually allows. The Claude API's beta RBAC Role endpoints let him read this directly:

```
GET /v1/organizations/rbac_roles
GET /v1/organizations/rbac_roles/{rbac_role_id}
GET /v1/organizations/rbac_roles/{rbac_role_id}/permissions
```

List RBAC Roles, the first call, returns the RBAC Roles in the organization. Get RBAC Role, the second, retrieves one role by ID. The third, List RBAC Role Permissions, answers his real question, because it lists the permissions that a role grants. He can list the roles, then call the permissions endpoint for each one to compare what they allow. All three calls use `GET`.